Claude artifacts, the shareable apps, tools and games that people make through conversation with Claude, had been created in large numbers by mid-2025. In its announcement of June 25, 2025, Anthropic said that millions of users had made over half a billion artifacts since launch. The company described the range as running from productivity tools to educational games.